Consider three jobs at a company with Claude Enterprise: finding where the groups that connect members to custom roles belong, configuring single sign-on for every linked organization, and turning on the Compliance API, which reads records for audits, so that it covers all linked organizations. The three share one level, above the individual Claude Enterprise and Claude Console organizations. That level is the parent organization, which such a company normally has.